Claude held a distinction in Semgrep's model testing, according to Anthropic's case study of the cybersecurity company. Semgrep runs its own task-specific evaluations, covering security work that ranges from filtering false positives to generating accurate remediation guidance. Claude was unique in being a top-performing model, defined as top 3, across every single one of those evals. The Claude version named in the case study's account of this testing is Claude 3.7 Sonnet.